Keeping first-party credentials away from third-party hosts is one of four requirements for any new platform client in the Anthropic SDK for C#. It is met by setting to null the `ApiKey` and `AuthToken` that the base client resolved from the environment. The other three are preserving scheme, host and port through `Uri.Authority` when rewriting URLs, honouring the timeout, retries and headers in `ClientOptions` instead of falling back on `HttpClient` defaults, and matching the header/scheme casing the provider expects. The contributor guide CLAUDE.md describes the existing Bedrock, Vertex, Foundry, AWS and Google Cloud clients as doing all four.